Owners in a Claude organization and Claude Tag admins are the two roles that can choose where a Claude Tag bundle applies. A bundle is a set of access for Claude in Slack, and it can be placed on **Slack** as a whole, on a workspace, or on a channel. The roles differ on one action: attaching a bundle to channels by name needs an Owner, so a Claude Tag admin who isn't an Owner can't do it.